The call chain `.post(...).header(...).header(...).json(&request).send().await` is how the Rust client in the Model Context Protocol (MCP) "Build an MCP client" tutorial sends a request to Anthropic's Messages API. It sets `x-api-key` to the API key, sets `anthropic-version` to the constant `ANTHROPIC_VERSION`, and attaches the request as JSON. A trailing `.context("Anthropic request failed")?` reports a failure to send.

```rust
let response = self
    .http
    .post(format!("{}/v1/messages", base_url.trim_end_matches('/')))
    .header("x-api-key", api_key)
    .header("anthropic-version", ANTHROPIC_VERSION)
    .json(&request)
    .send()
    .await
    .context("Anthropic request failed")?;
```